So that a supplier's bill can three-way-match against a real record on arrival, each approved purchase order gets a coded memo listing vendor, PO number, total, expected date, account, class and job. In Anthropic's small-business plugin, that memo goes to the `ap-processor` skill, provided QuickBooks or NetSuite is connected. The roles are divided: `ap-processor` only reads purchase orders and never creates them, while the approved document itself stays with the skill that sends the memo, inventory-planner.